# Worked example: assessing résumé screening with aia-generation

The `aia-generation` skill in Anthropic's claude-for-legal plugin `ai-governance-legal` gives this sample invocation for an AI impact assessment:

```
/ai-governance-legal:aia-generation "AI résumé screening for HR"
```

**Choosing the track.** A fast track is an abbreviated assessment, and the team's `~/.claude/plugins/config/claude-for-legal/ai-governance-legal/CLAUDE.md` defines what qualifies. Suppose this team's file has no fast-track criteria. The skill then defaults to a full assessment and asks the user which criteria should be captured for next time. Doubt leads to the same result: the skill holds that a fast track that turns out to be wrong is worse than a thorough assessment of something low-risk.

**Locating the tool in the workflow.** During intake, Claude is to ask how humans interact with the screening output. If a person reviews it, the system is assistive. Where a person is able to override it but usually doesn't, it is augmentative. With no human in the loop, it is automated.

**Asking who is affected.** The skill asks whether the output acts on employees, customers or third parties, who bears the harm when the tool errs through a false positive, false negative or hallucination, and what the worst realistic case would be. It also asks whether vulnerable groups are disproportionately in scope. Job applicants appear on the skill's list of such groups, alongside minors, people in financial distress and patients.

**Tagging pinpoint cites.** If the draft cites an NYC LL 144 rule section or an EU AI Act article number from model knowledge, that cite is marked `[verify-pinpoint]`. The skill treats such citations as the likeliest to be fabricated and says they should always be checked against a primary source.